**The Google-side step behind a Claude Tag service-account connector**

A nonprofit's volunteer webmaster finished the connect form in Claude Tag: key uploaded, user email entered, connector saved. Before telling the grant writers that Claude can read their Docs, he asks the organization's Google administrator whether anything remains on her side.

One step does. To reach Google Workspace data (Drive, Calendar, Gmail, Docs), the service account needs domain-wide delegation, the arrangement through which it impersonates a user. She configures it in the Google Admin console.

The delegation entry has to list every scope entered in the connector's **Scopes** field. If he entered `https://www.googleapis.com/auth/drive.readonly`, that scope goes in the entry. Had he left **Scopes** empty, she would list `https://www.googleapis.com/auth/cloud-platform`. Google refuses the token request if any requested scope is absent from the entry.